# Decision guide: who holds the EFS bucket and key on Amazon Bedrock?

A platform that serves Claude to its own end customers through Amazon Bedrock and offers Enterprise Frontier Safeguards (EFS) makes one storage decision per eligible end customer. EFS keeps retained prompts and responses in customer-controlled storage, which here is an S3 bucket with a KMS key. The party that holds them stores the data and reviews Safety Cases.

## What stays the same

The holder creates the bucket and key, using AWS's bucket and key instructions. The Region has to be the one in which the platform will create that end customer's Bedrock project.

## If the platform holds them

The data goes to the platform's bucket, and the platform reviews Safety Cases. Create the bucket in the same AWS account that sends the requests. Putting it in a different account means your own transcripts can be missing your system prompt and tool definitions.

## If the end customer holds them

The data goes to the end customer's bucket, and they review Safety Cases. This option has two consequences.

First, the end customer must give the platform's AWS role enough access to save the bucket on their project:

| Resource | Permissions |
| --- | --- |
| `amazon-bedrock-retention-storage-validation/*` only | `s3:GetObject`, `s3:PutObject` |
| The KMS key | `kms:GenerateDataKey`, `kms:Decrypt` |

Second, the transcripts delivered to the end customer omit the platform's system prompt and tool definitions. Check how your product builds prompts before going this way. Content from the end customer's users should not be placed in the system prompt, because the end customer's reviewers won't see it there.